**My data model marks every remote session from Claude's Compliance API as "hosted by Anthropic". Safe assumption?**

Not quite. The remote session endpoints (`/v1/compliance/apps/sessions/remote`) also return two kinds of session that need not run in Anthropic-managed environments:

- Claude Tag sessions that run on a self-hosted runner pool, with `product_surface` set to `claude_tag`. Claude Tag sessions in Anthropic-managed environments carry the same value.
- Sessions in the new projects experience, wherever they run, with `product_surface` set to `claude_projects`. These are a project's conversation and its threads.

Treat "remote" as the name of the endpoint family and avoid reading it as a statement about where the session ran. Coverage of both products is in beta, and the endpoints are available only to Claude Enterprise organizations.